**Role card: who can still edit what in Claude Tag read-only mode**

Read-only mode restricts changes that people make by hand in claude.ai and Slack. It belongs to the Claude Tag API, which is in beta (header `experimental-claude-tag-2026-10-21`) and available only to Claude Enterprise organizations. A role can unlock a change that the mode allows, but no role unlocks a refused one. An organization owner gets the same refusal as everyone else.

**Organization owner**
- Can make a new connection to a Slack workspace or Enterprise Grid.
- Can change a Claude Tag setting that the API doesn't manage.
- Can create a Bundle or change what it holds. A Bundle gives Claude access and holds, among other things, instructions, repositories, plugins, credentials, and domains, all edited in claude.ai.
- Cannot add a workspace of a connected Grid by hand, and cannot disconnect a workspace or Grid in claude.ai.

**Claude Tag admin**
- Can create Bundles and edit their contents, like an owner. Some other people can make limited changes too. Any of these edits can affect what Claude can use in a channel.

**People who can edit a channel**
- Can also change what that channel's own Bundle holds. The mode doesn't lock its placement either: people can attach, detach, and delete a channel's own Bundle wherever it is attached.

**People who can save a setting on a channel**
- Can change a setting that the API doesn't manage. Saving an allowed setting can set the channel up as a side effect, after which it appears in the API's list of channels.

**People who use Claude in Slack**
- Using Claude in a Grid workspace for the first time is allowed, and it sets that workspace up automatically, even though adding the same workspace by hand is refused.